**I assumed each person gets a private copy of the risk alerts from self-hosted Claude Managed Agents, like BCC. True? And where do the links inside lead?**

It doesn't work like BCC. Every risk detection email goes to all the addresses in `mail.recipients`, and each recipient can see the others. The links point to the address in `console.url`, which is where people open the console on your server.

```yaml
mail:
  host: smtp.example.com
  from: cma-server@example.com
  recipients:
    - alerts@example.com
    - platform-team@example.com
console:
  url: https://cma.example.com
```

With these settings, both addresses receive every alert, both are visible to each other, and the links go to `https://cma.example.com`. If `console.url` isn't set, the alerts have no link.